A release-notes generator needs its agent to work with GitHub. The developer has begun hand-writing PHP wrappers around each GitHub call and would prefer to plug in GitHub's hosted tool server.

Claude Managed Agents connects to such MCP servers through two entries in the agent definition. `mcpServers` declares the server's name and URL, and an MCP toolset in `tools` refers to it through `mcpServerName`, which matches the declared `name`. Both classes are in `Anthropic\Beta\Agents`. This form needs Claude PHP SDK 1.0.0 or later; earlier versions require a `type:` argument on most `::with()` calls.

```php
use Anthropic\Beta\Agents\BetaManagedAgentsMCPToolsetParams;
use Anthropic\Beta\Agents\BetaManagedAgentsURLMCPServerParams;

$agent = $client->beta->agents->create(
    name: 'GitHub Assistant',
    model: 'claude-opus-5-6',
    mcpServers: [
        BetaManagedAgentsURLMCPServerParams::with(
            name: 'github',
            url: 'https://api.githubcopilot.com/mcp/',
        ),
    ],
    tools: [
        BetaManagedAgentsMCPToolsetParams::with(mcpServerName: 'github'),
    ],
);
```

No credentials appear here; they go in a vault that the session attaches.